Support kiosks at a laundromat chain run hand-written code that strips some fields from follow-up calls, copies others forward, and retries unfinished turns. The maintainer would like to delete most of it.

The SDK thread helper for Claude API message threads (beta) does those jobs. It drops `system` and `tools` from continue requests, repeats fixed fields such as `model` each turn, and adds the beta header.

```python
thread = client.beta.messages.thread(
    model="claude-opus-5-6",
    max_tokens=1024,
    system="You help laundromat customers.",
)
reply = thread.send({"role": "user", "content": "Dryer 6 took my coins."})
if reply.stop_reason == "pause_turn":
    reply = thread.send()
```

Calling `send()` without messages resumes a `pause_turn` stop, and the helper replays the conversation on a 404 error. The method is `Send()` in Go and C#, and `send_message()` in Ruby. The helper's copy lives only in memory, so save your own if conversations must outlive the process.